The concept-map template in the Playground plugin's playground skill tells Claude to pre-populate the map with real data when the subject is a codebase or domain. Nodes should be 15-20 key concepts, each with real file paths and short descriptions. Edges should be 20-30 pre-drawn relationships based on the actual architecture. Every node's knowledge level defaults to "Fuzzy", so that the user adjusts from there.